**Writing the full name of a Claude API exception in Ruby or PHP**

To handle a 429 rate limit from the Claude API in Ruby, it is tempting to write `Anthropic::RateLimitError`, but the class does not sit directly under `Anthropic`. The Ruby SDK keeps its exceptions in an errors namespace, so the clause reads `rescue Anthropic::Errors::RateLimitError`. PHP is organized likewise: the 429 class is `Anthropic\Core\Exceptions\RateLimitException`. Other exception classes follow the same prefixes, `Anthropic::Errors::` in Ruby and `Anthropic\Core\Exceptions\` in PHP.